**Fixtures, mocks and patches in the sample authentication tests**

The authentication tests in Anthropic's guide "Scaling agentic coding across your organization" use pytest and `unittest.mock` to isolate the code under test. A `@pytest.fixture` builds `AuthSystem` with a `Mock()` database. `patch.object(..., return_value=...)` stubs database and internal methods, `pytest.raises(...)` checks errors, and `assert_called_once()` confirms that the reset email was sent.

```python
@pytest.fixture
def auth_system(self):
    return AuthSystem(secret_key="test_secret", db_connection=Mock())
```

```python
with patch.object(auth_system.db, 'get_user_by_email', return_value=None):
    with pytest.raises(AuthenticationError) as exc_info:
        auth_system.login("nonexistent@example.com", "any_password")
```